**Q: I want my Claude Managed Agents agent to call a function that lives in my own backend. Who executes it, and how does the answer get back?**

Use a custom tool, which your application executes. The exchange happens through events:

1. The agent emits an `agent.custom_tool_use` event when it wants to call the tool.
2. Your application reads the `evaluated_permission` on that event.
3. If the call is allowed, your code runs the tool and sends the output back in a `user.custom_tool_result` event.

Check `evaluated_permission` before running anything, because seeing the event does not by itself mean that the call is allowed. This differs from MCP tools (`mcp_toolset`), which Anthropic's orchestration layer runs.